Incomplete charts are the result of charting before the company research (Task 1), financial model (Task 2) and valuation (Task 3) exist. To prevent this, Claude is instructed to halt at once if one of those earlier tasks is outstanding and to tell the user which must be finished first. Filling gaps with placeholders is ruled out, and so is dropping a chart because its data is missing. These rules govern Task 4, Chart Generation, of the initiating-coverage skill in Anthropic's anthropics/financial-services repository.